Newly assigned to a construction dispute, a junior in-house lawyer opens the matter's folder and wants to know where the latest news is and how to read it. In Anthropic's litigation-legal plugin (anthropics/claude-for-legal), the `/matter-update` skill writes each event to `~/.claude/plugins/config/claude-for-legal/litigation-legal/matters/[slug]/history.md`, where `[slug]` identifies the matter. The most recent entry sits at the top, directly under the `---` that follows the header. Entries follow this template:

```markdown
## [YYYY-MM-DD] — [Event type]: [short title]

[Paragraph summary.]

**Fields changed:**
- [field]: [old → new]
- [field]: [old → new]

**Related doc:** [path, if provided]
```

If an event changed no fields, the "Fields changed" block is omitted, and the related document path appears only if one was provided.